**`No available ports for OAuth redirect` before v2.1.268**

In Claude Code versions before v2.1.268, `No available ports for OAuth redirect` had an extra cause. Those versions didn't fall back to a port assigned by the operating system for the local listener that receives a remote MCP server's OAuth callback. The message therefore also appeared when only the ports Claude Code picked itself couldn't be bound. That can happen on Windows hosts where Hyper-V reserves port ranges covering the ports Claude Code picks from.